**Which Claude plugin provides `search_accommodations`**

Three tools named `search_accommodations`, `get_accommodation_details` and `get_accommodation_offers` appear together under the "Tools" heading of one Claude marketplace listing on claude.com. They make up the full tool list shown for a plugin whose stated purpose is hotel search and comparison with public and private wholesale rates. The plugin that provides all three to Claude is Brek - Hotel Wholesale Booking.